**Does the `ant` CLI support federation, or only the SDK?**

*I thought those Claude federation env vars were SDK-only. Can a shell step using `ant` authenticate this way?*

It can. The `ant` CLI reads Workload Identity Federation environment variables too, such as `ANTHROPIC_FEDERATION_RULE_ID`, `ANTHROPIC_ORGANIZATION_ID`, `ANTHROPIC_SERVICE_ACCOUNT_ID` and `ANTHROPIC_IDENTITY_TOKEN_FILE`.

If you prefer the command line, the CLI takes four flags instead: `--federation-rule`, `--organization-id`, `--service-account-id` and `--identity-token-file`.

With either flags or variables, each command exchanges the identity token again. A workload that runs more than one `ant` command should therefore use a federation profile, which caches the access token between commands.